**Non-English plugin names and where the manifest goes**

*Our team works in Greek and French. Must a plugin's name be ASCII? Also, can `plugin.json` sit at the root of the upload?*

ASCII isn't required. In the Claude Enterprise Plugins API, the manifest's `name` accepts lowercase letters from any alphabet, plus digits and hyphens, up to 64 characters. `résumé-helper` works. Uppercase letters, spaces, underscores and other punctuation are rejected.

The location is fixed: an upload must hold exactly one manifest, at `.claude-plugin/plugin.json`, and it has to declare `name`. Two more fields have length caps, with `displayName` at most 64 characters and `description` at most 500.

```json
{
  "name": "résumé-helper",
  "displayName": "Résumé Helper",
  "description": "Drafts and reviews résumés."
}
```